**Q: A 200 on the retry means my fallback credit was applied, right? Billing shows cache writes anyway.**

A successful retry doesn't prove that the credit applied. With fallback credit, a Claude Platform beta (`fallback-credit-2026-07-01`) in which a retry redeems a token from a refused request, the outcome is reported in `usage.fallback_credit.status`.

If the status is `not_applied`, look at `reason`, which names the check that failed. Fix what it points to and resend, because a corrected retry can often still redeem the token within 5 minutes.

If the status is `redeemed`, the credit did apply, but it covers only the part that the first model read from its cache.